Inside a coroutine, a Claude API request can be written with `await` while `max_tokens`, `messages` and `model` stay exactly as they would be in synchronous code. What changes in the Anthropic Python SDK is the client class: the import and constructor use `AsyncAnthropic` where a synchronous script would use `Anthropic`.

```python
import asyncio
from anthropic import AsyncAnthropic

client = AsyncAnthropic()


async def main() -> None:
    message = await client.messages.create(
        model="claude-opus-5-6",
        max_tokens=1024,
        messages=[{"role": "user", "content": "Suggest a name for a bakery."}],
    )
    print(message.content)


asyncio.run(main())
```